`x-mcp-header` is the JSON Schema extension in MCP's SEP-2243 (created 2026-02-04) that marks a tool parameter for mirroring into an HTTP header on the Streamable HTTP transport. Its value is an explicit header name; the name is not derived from the parameter's name. Three reasons are given. Header names are case-insensitive, but JSON Schema property names are case-sensitive. Header names are limited to ASCII, but tool parameter names may contain arbitrary Unicode. An explicit name also removes the need for a complex scheme for nested properties. This describes the design as accepted, and the current specification governs.